**`~~project tracker` in the Data Analyst plugin**

`~~project tracker` is the placeholder for the project tracker category in the Data Analyst plugin from the anthropics/knowledge-work-plugins GitHub repository. Wherever it appears in the plugin's files, it means the project tracking tool that the user has connected. The included MCP server for this category is Atlassian (Jira/Confluence). Linear and Asana are listed in the plugin's `CONNECTORS.md` as other options.